A contractor is designing a pipeline for a property management firm that processes thousands of maintenance requests, each needing several steps with Claude. He has drafted a proposal around Claude Managed Agents, the beta alternative to the Messages API for large jobs that repeat a step across many items. Then the client mentions that the company already reaches Claude through a platform it chose last year, and he realises he never asked which one.

That question comes before the design. Managed Agents may not be available on a given developer's platform, so its availability has to be confirmed for the platform the firm actually uses before the proposal depends on it.

If Managed Agents is offered there, the plan can go ahead. If it is missing, Managed Agents is off the table for this client, and the maintenance pipeline can be built on the Messages API.